Archiving an MCP tunnel in Claude Enterprise can't be undone. When replacing a tunnel marked "This is a beta tunnel", this step comes after every old install has been stopped. The Owner opens the tunnel that has the old domain, opens its three-dot menu, and selects **Archive**. No tokens need revoking beforehand, because the old beta tunnel has neither connect tokens nor setup tokens.